**Self-check quiz: credentials on a self-hosted Claude Managed Agents server**

**1. A colleague wants to try the self-hosted product. How do they get in?**
They ask their Anthropic account team for access. Someone who belongs to a Claude Console organization that already has it signs in to the Claude Console and switches to that organization.

**2. A ticketing MCP server should allow one agent more than another. Which mechanism applies?**
Agent identity. The server signs a short-lived token naming the agent, which lets the MCP server or gateway treat each agent separately.

**3. An agent's shell commands call a service, and the sandbox shouldn't hold the real secret. Which mechanism applies?**
Environment variable credentials. The sandbox gets a placeholder, and the egress gateway puts the real value into the agent's requests.

**4. Name the four places where the server can keep vault credentials.**
AWS Secrets Manager, Google Cloud Secret Manager, HashiCorp Vault, and Azure Key Vault.

**5. On Kubernetes, you ran this command. What is left before the server has the agent identity signing key?**

```bash
kubectl -n cma-server create secret generic cma-agent-identity --from-file=agent-identity/signing-key.pem
```

The server chart's values file must set `server.agentIdentity.secretName` to `cma-agent-identity`.

**6. On Docker Compose, what are the steps for the same job?**
Move `agent-identity` into the archive's `compose` directory if there is one. In `docker-compose.yml`, delete `volumes: *server_mounts` from the `cma-server` service and uncomment the `volumes:` block below that line. From the directory containing the key's folder, run `sudo chown -R root:root agent-identity`.

**7. Who skips the `chown`?**
Users of Docker Desktop on macOS and of rootless Docker.

**8. You had customized `x-server-mounts`. Does `cma-server` keep that change?**
Only if you repeat it in the uncommented block, because the service no longer reads the list.